Clearing tokens out of a cached prompt does not guarantee a smaller bill. In Anthropic's August 19, 2026 triage tests on Claude Sonnet 5, with prompt caching and input trimming already on, removing 2,000 or more tokens past the 20,000 mark made the 20-issue job 73% more expensive. Removing 40,000 or more past the 50,000 mark left the long job 4% more expensive, below the 10% needed to count as a change. The latest three tool uses were preserved each time. The lever behind both results was context editing.